**The model is available there, but are your tools?**

An agent definition on self-hosted Claude Managed Agents works under any provider that serves its model, yet model availability is not the only thing to confirm. Certain tools and agent settings vary with the service that answers the model calls, be it the Claude API, Amazon Bedrock, Claude Models on Google Cloud (Google managed), Microsoft Foundry, or your own gateway. The thing to consult ahead of the choice is feature support by inference provider.